**A key copied from a teammate's laptop**

A language-flashcard app inherited a verification script from a developer who has since moved teams. The script contains a public key, and nobody remembers where it came from. Asking the API again would only compare the server with itself.

The script checks checkpoints, the signed statements that commit to every entry in the Access Transparency transparency log (in beta, for eligible customers, read through the Compliance API). Anthropic publishes the fingerprint of every checkpoint-signing key in the "Published key fingerprints" table of its documentation, outside the API, so the serving path cannot alter it. A fingerprint is the SHA-256 of the key's DER `SubjectPublicKeyInfo`, written as 64 lowercase hex digits. The team computes it for the inherited key and looks for a match in the table. The same check works whether a key came from an earlier `GET /keys` response or from tooling that pins it.